`authorization_token` on a Claude Managed Agents (beta) `github_repository` resource carries the GitHub personal access token for the mount. To load skills from a private repository, the token must have access to that repository. The flow is the same one used for any repository mount. The field is `authorizationToken` in Java and PHP and `AuthorizationToken` in C# and Go. In Python:

```python
{
    "type": "github_repository",
    "url": "https://github.com/org/repo",
    "mount_path": "/workspace/repo",
    "authorization_token": "ghp_your_github_token",
}
```